**`CLAUDE_CODE_WORKFLOW_PREFIX_STAGGER_MS`**

`CLAUDE_CODE_WORKFLOW_PREFIX_STAGGER_MS` (Claude Code v2.1.229 or later) caps, in milliseconds, how long a workflow agent waits for a sibling's first response to begin before sending its own first request. The wait occurs when a fan-out starts several agents sharing a prompt-cache prefix. Claude Code holds all but the first agent, so that the others read the cached prefix instead of each processing it uncached.

The default is `5000`, and `0` disables the wait:

```bash
export CLAUDE_CODE_WORKFLOW_PREFIX_STAGGER_MS="0"
```

When `DISABLE_PROMPT_CACHING` is set, agents never wait.